Fallback models on Claude Platform usually can't read the thinking produced by the first model. A fallback model is the one that receives a request after a safety classifier refused it on the original model, and thinking is that original model's reasoning. An application that falls back should therefore not count on the earlier reasoning carrying over. The limit is the usual case, not a rule for every fallback.